The Agent SDK Dev plugin, a development kit on the Claude plugin marketplace for Claude Agent SDK applications written in TypeScript and Python, includes verification agents among its key features. These are agents whose job is to check an application. The plugin's listing names four areas that they examine: whether the SDK is used in correct patterns, type safety, security practices, and how complete the documentation is.